"Good adoption soon" gives a Claude Enterprise admin nothing to check, whereas "Every granted group returning weekly within eight weeks" can be compared with a readable analytics signal each month. A statement of the second kind names which groups should be active by when, and how many members using Claude (breadth) and how much reliance on it (depth) separate on track from behind. Such a statement is called a pace goal.